# Questions and answers: how a Claude Managed Agents preview begins and ends

Event deltas, part of the Claude Managed Agents beta (header `managed-agents-2026-04-01`), preview an `agent.message` before its buffered, completed form is emitted.

**In what order do events arrive?**
One `session.status_running` opens the turn. If the turn completes normally, every model request in it emits `span.model_request_start`, then `event_start`, then the `event_delta` events, then the buffered `agent.message`, and finally `span.model_request_end`.

**Which stop event ends a preview?**
None exists. The format intentionally differs from Messages API streaming: after a single `event_start` come only `event_delta` events, with no start or stop markers per content block and no stop for the previewed event. The delta type is `content_delta` where the Messages API has `content_block_delta`, so a Messages API accumulator needs changes before it can be used.

**Then how does a client know that a preview is finished?**
Normally the buffered event tells it, because that event is the last thing the connection delivers for its `id`. After an error or interruption the buffered event might not appear at all. `span.model_request_end` still does, and any preview left unreconciled at that point should be closed, since its deltas are over.

**Can the same preview start twice?**
Not on one connection, which emits at most one `event_start` for a given `event_id`.

**Do preview events have their own IDs or timestamps?**
No. `event_start` and `event_delta` lack the `id` and `processed_at` that persisted events have, and they refer only to the `id` of the event being previewed.

**Why do their names look different from `agent.message`?**
Persisted event types follow a `{domain}.{action}` pattern, and these two type strings are the exception to it.